Logs from a Claude Managed Agents client sometimes list one prompt on two lines, even though the app sent it only once. Compare the `processed_at` values before assuming a double send. If the earlier line has `null` and the later one has a timestamp, the stream has reported a single event in its two states: waiting behind earlier events, then processed by the agent. This is the expected way for a `user.message` to appear on the session event stream when it has to queue.